A product counsel listed "EU regulators" as an interest but set up only `edpb.europa.eu` as a feed. She wonders whether quiet weeks are real or a blind spot, and she doesn't want daily reminders about state attorneys general, whom she chose to skip.

Step 0 of the `reg-feed-watcher` skill (regulatory-legal plugin, anthropics/claude-for-legal) is a coverage check before any pull. It tells Claude to compare her watchlist and feed configuration against the skill's `references/source-catalog.md`. An obvious gap, such as missing ICO, CNIL and DPC Ireland, is flagged once at the top of the digest under "Coverage gap noticed", with an offer to suggest additions and a pointer to `/regulatory-legal:cold-start-interview --redo` or a direct edit of CLAUDE.md.

The skill says not to nag about the same gap. An explicit "skip state AGs for now" is respected and noted in CLAUDE.md so it sticks.